**A teammate says `user_cost_report` has been shut off for Claude Enterprise. Is our integration about to break?**

Your teammate is mistaken. The four report endpoints of the Claude Enterprise Analytics API under `/v1/organizations/analytics/`, namely `usage_report`, `cost_report`, `user_usage_report` and `user_cost_report`, are labeled legacy, but they remain supported.

The newer option for a Claude Enterprise organization is the Usage and Cost Analytics API, which is in beta. It has two endpoints: `GET /v1/organizations/analytics/usage` for token and request counts, and `GET /v1/organizations/analytics/cost` for cost in USD. You can migrate to these when you need something they add, such as seeing every group in a time bucket instead of only the top 100.